**Do older Claude artifacts still work?**

*Question:* I made a bunch of artifacts in Claude chats before September 2026 and published links to a few of them. Someone told me the old ones are all dead now and I'd need to rebuild them. Is that true?

*Answer:* No, you were told wrong. Artifacts you made in a chat before September 16, 2026 still work, so you don't need to rebuild them to keep using them. Their published links still open too, which means a link you handed out back then continues to lead to the artifact. You can still share one of those older artifacts, and you can unpublish one if you no longer want it published.